`aws_region` and `aws_account_id` are the two settings that go with `platform = "bedrock"` in the Anthropic Terraform provider (beta). Together they configure it for Claude Managed Agents on Amazon Bedrock. The block carries no `organization_id`, and the configuration may use only the provider's Amazon Bedrock types.

```hcl
provider "anthropic" {
  platform       = "bedrock"
  aws_region     = var.aws_region
  aws_account_id = var.aws_account_id
}
```